**The risk of `audioOption.connect = true`**

`audioOption.connect = true`, set on the session context while joining a Zoom Video SDK session, carries a timing risk according to the Zoom plugin's Video SDK Windows guide. The guide says the setting may cause audio to connect before the session is fully established. As a result, the app could potentially miss early audio callbacks.

```cpp
sessionContext.audioOption.connect = true;  // May miss audio callbacks
```